Lua LSP, the Claude Code plugin that integrates the Lua Language Server, offers features like go-to-definition, code completion, type checking, diagnostics and hover documentation. Its Claude marketplace listing gives these five as examples of the intelligent code assistance that the plugin provides for Lua development in Claude Code.